Get Session Thread can be called on the Claude API with curl as shown below. The request goes to `api.anthropic.com`, names the session and thread in the path, sets the API version and the Managed Agents beta header, and passes the API key as a bearer token in the `Authorization` header.

```bash
curl https://api.anthropic.com/v1/sessions/$SESSION_ID/threads/$THREAD_ID \
    -H 'anthropic-version: 2026-10-21' \
    -H 'anthropic-beta: managed-agents-2026-04-01' \
    -H "Authorization: Bearer $ANTHROPIC_API_KEY"
```